An agency that builds storefronts spent months writing rules for Cursor and Copilot. Lena, who is setting up Claude Code for the team, was about to retype those rules into a new instruction file one at a time.

The `/init` command in Claude Code generates a `CLAUDE.md`, the file of persistent instructions that Claude reads at the start of every session, and it folds in the relevant parts of other tools' files. It reads Cursor rules from `.cursor/rules/` or `.cursorrules` and Copilot rules from `.github/copilot-instructions.md`.

One of the agency's repositories also holds Windsurf and Cline rules. Those need the environment variable `CLAUDE_CODE_NEW_INIT=1`. With it set, `/init` also reads `AGENTS.md`, `.devin/rules/`, `.windsurf/rules/` or `.windsurfrules`, and `.clinerules`.